Access Transparency, which records human access by Anthropic personnel to content sent through the Claude Messages API or Claude Code sessions, does not cover Claude for Enterprise and Claude Apps. That group consists of claude.ai Enterprise seats, Claude for Work, Cowork and Claude in Chrome. The Claude consumer products are excluded too: the Claude Free, Pro, Max and Ultra plans.